**Reading the response after setting up a Claude Tag channel**

After `POST /v1/organizations/claude_tag/slack_channels` (beta, Claude API) succeeds, the caller finds the channel's identifier in `id`, its setup time in `created_at`, and Slack's own identifiers in `slack`. The values under `settings` are the channel's own stored ones, or the ones that apply in the channel when `include_inherited` is used, and `sources` shows which settings level supplied each. This response object carries `type: "slack_channel"` and is named `BetaClaudeTagSlackChannel`.